**Would switching providers get me a non-beta version of compaction with preserved thinking, or a second endpoint for it?**

No on both counts. Compaction and preserved thinking, which keeps thinking blocks valid in the turns that follow an API-written summary, has one listed API: the Messages API. Its status reads Beta wherever it's offered:

- Claude API
- Claude Models on Google Cloud (Google managed)
- Microsoft Foundry (hosted on Anthropic)
- Microsoft Foundry (hosted on Azure)
- Amazon Bedrock
- Claude Platform on AWS

What changes between providers is the set of supported models. The first three list nine, Claude Platform on AWS lists seven, and Amazon Bedrock and Azure-hosted Foundry list four each. The required beta header is `compact-2026-09-04`.